**We set our own `autoMode.environment` list in managed settings. Do Claude Desktop and Agent SDK apps keep the built-in entries alongside ours?**

Only if your list includes `"$defaults"`. Claude Code 2.1.326 changed things so that a managed `autoMode.environment` list without `"$defaults"` replaces every built-in entry in Claude Desktop and Agent SDK apps too. An administrator who deployed such a list therefore loses the built-in auto mode entries in those apps after the update. The changelog gives two remedies: add `"$defaults"` to the managed list, or copy the sensitive-target entries from the built-in set into your own list.